Files Claude read earlier, skills invoked earlier, and the complete chat history all stay behind when Claude Code starts a subagent, unless that subagent is a fork. The new context window is isolated and starts fresh. Copies of the user's recent messages can come along when the session is in auto mode. What the subagent builds its work on is a task summary composed by Claude at handoff, known as the delegation message.